An independent game developer subscribes to Claude Ultra and wants to prototype a quest generator that calls Claude from code. She assumes the subscription covers only chat, and is about to budget separately for her first experiments with the Claude API.

Her plan already includes something for this. On October 7, 2026, monthly API credits became part of three Claude subscription plans: Max, Ultra, and Team. The credits are for API use, and they have to be claimed, so claiming them is her first step before paying for prototype traffic. A collaborator on a Max plan, or a small studio on a Team plan, is covered by the same change.